**Q: I created my agent. Now what? How do I get it running?**

In Claude Managed Agents, you need an environment and then a session that ties the environment to the agent. Both calls are on the Anthropic Python SDK's beta surface. In this example, `agent` is the object returned by `client.beta.agents.create`:

```python
env = client.beta.environments.create(
    name="cookbook-mongodb-notes-env",
    config={"type": "cloud", "networking": {"type": "limited"}},
)
session = client.beta.sessions.create(
    environment_id=env.id,
    agent={"type": "agent", "id": agent.id, "version": agent.version},
    title="MongoDB notes (host-side custom tool)",
)
```

The config requests a `cloud` environment with `limited` networking. The `agent` argument is a dict that carries `"type": "agent"`, the agent's `id` and its `version`. Keep `session.id`, because you use it to stream and send events through `client.beta.sessions.events`.